**I'm new to federating AKS with the Claude API and my token exchange keeps being denied. Is there a short list of usual suspects on the Azure side?**

Four causes are the most common when Workload Identity Federation fails with Entra Workload Identity on Azure Kubernetes Service (AKS). Decode the Microsoft Entra token and check each:

- **Issuer mismatch:** the token's `iss` differs from the `issuer_url` registered with Anthropic.
- **Token lifetime:** the token lives longer than the issuer's `max_jwt_lifetime_seconds` accepts.
- **Audience mismatch:** the token's `aud` differs from the `audience` in the federation rule, the record that says which token claims to accept.
- **Claim name mismatch:** the rule matches on a claim that is absent from the token. Such a rule never passes.